**I assumed Claude picks an MCP prompt by itself when it seems relevant. Is that how they work?**

It isn't. Prompts in the Model Context Protocol (MCP) are user-controlled. A prompt is a predefined workflow, and it runs when a user decides to run it. The trigger is an interaction with the interface, such as clicking a button, selecting a menu item, or entering a slash command. The primitive that Claude invokes on its own decision is the tool, which is a function the model calls to accomplish a task. If your design depends on the model choosing the moment, think of a tool; if it depends on a person choosing the moment, a prompt is the match.